**`--api-key` and `--auth-token` are removed in `ant` 2.0.0**

`--api-key` and `--auth-token` passed a credential as a flag value to `ant`, the Claude API CLI. Version 2.0.0 removes both, because a value on the command line shows up in shell history and process listings. They had printed a deprecation warning since v1.27.0, and a command that still uses one stops with `flag provided but not defined`. In place of `--api-key`, use `ANTHROPIC_API_KEY`, `--api-key-stdin`, or `ant auth login`. For `--auth-token`, use `ANTHROPIC_AUTH_TOKEN` or `--auth-token-stdin`.

```bash
# Before
ant --api-key "$KEY" models list

# After
export ANTHROPIC_API_KEY="$KEY"
ant models list
```